Every failure in Priya's overnight translation job prints the same vague line, so in the morning she can't tell whether Claude's servers rejected a request or something else went wrong. Her job uses Anthropic's Rust SDK for the Claude API, the `anthropic` crate (public beta), where a failed call returns an `anthropic::CallError`. Matching on that error separates the cases. The `CallError::Api` variant holds an error that the API returned, and `e.status()` gives its status. A final `Err(e)` arm catches every other kind of failure.

```rust
use anthropic::CallError;

match client.messages().create(params).await {
    Ok(message) => println!("{}", message.text()),
    Err(CallError::Api(e)) => eprintln!("the API returned status {}", e.status()),
    Err(e) => eprintln!("{e}"),
}
```

With this match in place, her output shows a status whenever the API answered with an error, and the error's own message otherwise.